**A colleague told me the Laravel Boost plugin has passed twenty thousand installs. Is that accurate?**

Your colleague's figure holds. The Claude marketplace listing for the Laravel Boost plugin showed 21,924 installs, which is above twenty thousand. That number is the count as it was displayed on the listing at one point, so the figure shown on a later visit may be different. The plugin being counted is a Laravel development toolkit that runs as an MCP server (a process that Claude connects to) through `php artisan boost:mcp`, and it provides assistance with Artisan commands, Eloquent queries, routing, migrations and framework-specific code generation in Laravel applications.